# Troubleshooting: HTTP 400 from Get File Metadata (Claude API)

**Symptom.** A request to `GET /v1/files/{file_id}`, the endpoint in the Claude API's beta files reference that retrieves a file's metadata, answers with HTTP status 400. Your code expected a `BetaFileMetadata` object, which is what this endpoint returns when it succeeds.

**Why the status is not enough.** The endpoint has four specific error codes, and every one of them is delivered with status 400. Looking only at the status line cannot tell you which of the four occurred.

**Where to look.** Open the response body and read the nested field `error.details.error_code`. That field holds the specific code. Compare its value with this list:

| Value of `error.details.error_code` | HTTP status |
|---|---|
| `claude_code_key_creator_not_member` | 400 |
| `cmek_key_disabled` | 400 |
| `cmek_key_network_blocked` | 400 |
| `organization_on_hold` | 400 |

Compare the whole string. Two of the codes begin with `cmek_key_`, so a prefix match would treat `cmek_key_disabled` and `cmek_key_network_blocked` as the same failure.

**If none of the four matches.** The list is not the full set of possible failures. Like any method of the Claude API, Get File Metadata can also return the API's general HTTP errors. Error handling for this call needs a fallback branch for those, in addition to the branches for the four named codes.